**Q: I understood that an eval-driven Claude cost search only goes down in tier or up in effort. Would it ever try a bigger model?**

Once, through the extension trigger, the walk's only upward move. The extension tier is the frontier model that sits above your tier × effort grid. Probe its low-effort cell before stopping when both conditions hold: the top row's low-effort cell failed the quality floor, and that row's passing cells price near the extension tier.

This is also the only recovery path for a tier that the cost-plausibility screen (the up-front filter on which tiers enter the grid) wrongly excluded. Project the extension's cost effort-matched: its token prices times a token profile measured at low effort.